A Claude Cowork user who wants to work with monday.com boards and tasks from inside a conversation can look in the Claude plugin marketplace. The address claude.com/marketplace/plugins/monday-com holds the relevant listing. What is listed there is titled simply "monday.com", and it is described as the official plugin from monday.com's side for Claude Cowork.